**Q: If I give a Claude Managed Agent access to my MongoDB Atlas data, doesn't my connection string have to go into the agent's sandbox so it can run queries?**

No. In the Claude Cookbook fraud review agent for Claude Managed Agents with MongoDB Atlas, database access is exposed as custom tools, and the Python `pymongo` code behind each tool runs in your own host process, never in the sandbox. When the agent calls a tool such as `get_transaction`, the session pauses, your application runs the handler against Atlas, and it sends the JSON result back. The agent sees only that result. It never touches the database or the connection string, so `MONGO_URI` stays on your side while the agent loop and sandbox run on Anthropic's side.